Two weeks after a first contract review, a deal coordinator learns that the seller has uploaded thirty more agreements and the team has one more question to ask. She dreads describing every column again.

The tabular-review skill in the corporate-legal plugin of Anthropic's claude-for-legal repository saves the column definitions for reuse. It writes the schema to `.review-schema.yaml` next to the output and treats that file as the reusable artifact: the user can edit it, add a column or re-run it against new documents. She can add her column and point the skill at the existing file:

```
/corporate-legal:tabular-review --schema .review-schema.yaml --docs ./vdr/02-Contracts/
```

When Claude builds a schema, the skill tells it to show the schema to the user and get confirmation before fanning out, the step that runs one sub-agent per document.